**Q: I write a lot of Google Apps Script. Has any company reported real numbers from using Claude Code on it?**

Classmethod, a cloud integrator in Japan, has. Anthropic's customer story about the company reported that Claude Code cut its Google Apps Script (GAS) task processing time by 96%. Tasks that used to consume 24 hours were finished in 1 hour. Classmethod also commented on how correct the generated scripts were, saying, "The implementation accuracy is particularly excellent in GAS." Anthropic's story singles out this Apps Script automation as a showcase of Classmethod's efficiency gains and as a sign that Claude Code understands and generates code across frameworks and environments.